**How to detect and classify web fetch failures in the Claude API**

The web fetch tool retrieves webpages and PDFs for Claude in a Messages API request. Its failures do not surface as HTTP errors, so they need their own check.

**Step 1: Look in the body.** The API answers 200, hands the error result to Claude, and lets the turn continue. Scan the response content for blocks of this shape:

```json
{
  "type": "web_fetch_tool_result",
  "tool_use_id": "srvtoolu_a93jad",
  "content": {
    "type": "web_fetch_tool_result_error",
    "error_code": "url_not_accessible"
  }
}
```

**Step 2: Sort input and operational codes.**

| `error_code` | Cause |
|---|---|
| `invalid_tool_input` | Bad input, such as a malformed URL or a non-HTTP(S) scheme |
| `url_too_long` | The URL is over 250 characters |
| `url_not_accessible` | The fetch failed with an HTTP error |
| `too_many_requests` | The rate limit was exceeded |
| `max_uses_exceeded` | The maximum number of web fetch uses was exceeded |
| `unavailable` | An internal error occurred |

**Step 3: Sort content codes.** `unsupported_content_type` means the tool does not support what the URL returned. Text, HTML and PDF are supported. Because that set can expand without notice, this error should not serve as your mechanism for blocking other types.

`content_too_large` has two triggers. A fetched PDF would push the request beyond the PDF page or size limits, or content other than text, HTML or PDF does not fit in the context window.

**Step 4: Cover URL policy codes.** Two further codes, `url_not_allowed` and `url_not_in_prior_context`, report that the address was blocked by a rule or had not appeared earlier in an accepted part of the conversation.